Six models can keep a conversation going during a slow tool call on every platform that offers the option: Claude Opus 5.5, Opus 5, Opus 4.8, Sonnet 5.5, Sonnet 5, and Haiku 5.5. Support for the others varies. The platforms are the Claude API, Claude Platform on AWS, Amazon Bedrock, Amazon Bedrock (bedrock-runtime, only with InvokeModel rather than Converse, and outside AWS GovCloud), both the Anthropic managed and Google managed forms of Claude Models on Google Cloud, and Microsoft Foundry whether hosted on Anthropic or on Azure. The Messages API feature in question is async tools.